**The Quality Register banner**

The Quality Register banner in Claude for Manufacturing's `ncr-writeup` skill reads: "Tracks NCRs run through this plugin since [date]. Not your full quality library." NCRs are nonconformance reports, and the banner exists because a manager who sees an open count would otherwise assume that it covers everything. The register is not a system of record and is not an approval gate. It carries each NCR by reference, never the document itself, and nothing in it reaches a customer.